**Q: If we set `sshTransport` to `builtin`, we can uninstall OpenSSH from the devices, since Claude Desktop has its own client. Correct?**

A: No, keep OpenSSH installed. Setting `sshTransport` to `builtin` (Claude Desktop 1.52386.0 or later) means that the app's built-in SSH client makes the connection to the host, but Claude Desktop still runs the device's OpenSSH tools for three jobs:

* evaluating the user's SSH configuration
* looking up host keys
* running the session's terminal

Each device that uses SSH remote sessions therefore needs the OpenSSH client (`ssh` and `ssh-keygen`), even when the built-in client is the one selected for connecting.